When a long Claude conversation is compacted, the summary's intended reader is the assistant that has to pick the work back up. The Claude Cookbook's January 2026 session memory compaction recipe therefore tells Claude: "Optimize for the assistant's ability to continue working, not human readability." It also asks for a structured summary that loses none of the information needed to carry on without a break. In the recipe's Python code, which uses `claude-sonnet-4-6`, these instructions live in the constant `SESSION_MEMORY_PROMPT`.